# What a Managed Agents Deployment Is

In the beta Managed Agents part of the Claude API, a deployment is a configured instance of an agent. It ties the agent to everything the agent needs in order to run autonomously: an environment, credentials, initial events and, optionally, a schedule. You create one with `POST /v1/deployments`, and the response is a `BetaManagedAgentsDeployment` object whose `type` is `"deployment"`.

The parts of that binding correspond to request parameters. `environment_id` names the environment that defines the container configuration for the deployment's sessions. `initial_events` holds between 1 and 50 events that are sent to every session right after it is created. Credentials come from `vault_ids`, an optional array of at most 50 vault IDs; the agent can use the credentials stored in those vaults during sessions created from the deployment. The optional `resources` array mounts as many as 500 items into each session's container, and every item is a `github_repository`, a `file` or a `memory_store`.

Recurrence is controlled by the optional `schedule` parameter, which has `type: "cron"`. A deployment that has a schedule fires automatically. Setting `schedule` obliges you to supply both an `expression` and a `timezone`, and the timezone is validated against the IANA timezone database, so values look like `"America/Los_Angeles"` or `"UTC"`.

The agent named in the request must exist and must not be archived. Passing its ID as a string pins the latest version. In the response, `agent` comes back as a reference with `type: "agent"`, an `id` and a numeric `version`, which shows the concrete version that the deployment runs. The response also carries `archived_at`, the time the deployment was archived, which is null for a deployment that has not been archived.